A policy analyst at a health insurer gets a request for a service for which nobody can locate a matching coverage policy. He wants to know whether the AI review tool stops at that point or carries on.

The Prior Authorization Review Skill, part of Anthropic's anthropics/healthcare GitHub repository, handles this in the decision table of `references/rubric.md`. Under Lenient Mode, the skill's default policy, the row "Coverage policy not found" has the action "PENDING or continue", and the reason given is "May need manual policy research." It is the one row in the Lenient Mode table that offers two possible actions, so the review may hold the request as PENDING or proceed. Either way, the analyst should expect that someone may have to research the policy by hand. Lenient Mode does not recommend a denial in this case.